**Request higher limits** is the control to use on the Claude Console's Rate limits page, if it is shown, for organizations on Claude Models on Google Cloud (Anthropic managed) or Claude Platform on AWS that need more capacity than the Scale tier provides. On the Claude API otherwise, limits above Scale fall under the Custom tier, and the way to ask for them is to contact sales through that same Rate limits page.